When chat messages reference a file and the actual bytes are needed, metadata is not enough. Anthropic's Compliance API delivers the file's binary content through a separate request, built by placing the `claude_file_id` in the files path and appending `/content`. The API reference lists this operation under the name Download file content:

```http
GET /v1/compliance/apps/chats/files/{claude_file_id}/content
```